**Printing a reply while preserving compacted history in Rust**

A chat loop written with the Claude API Rust SDK often shows the user the reply's text and then stores the reply for the next turn. With the beta compaction feature (`compact-2026-01-12`), these two steps must use different things. Text is fine for display, but storing only the text discards the compaction blocks in the response. The stored turn should be the complete message, passed to `add_message`.

```rust
let message = client.beta().messages().create(&params).await?;
println!("{}", message.text());
params = params.add_message(message);
```